Adaption's plugin for Claude has five fine-tuning tools: `list_training_models`, `recommend_autoscientist_hyperparameters`, `create_autoscientist_run`, `get_autoscientist_run` and `list_autoscientist_runs`. AutoScientist, the name in four of them, refers to Adaption's training runs. Together the tools match the plugin's fine-tuning features of browsing base models, getting hyperparameter recommendations, and launching and monitoring runs.